The UDL (Universal Design for Learning) defaults in the English language arts reference of Anthropic's `k12-lesson-differentiation` skill consist of two features: sentence supports and a vocabulary glossary. Claude applies them silently when the teacher has not specified otherwise. The reference requires them in all three student materials, those for the below, at and above grade-level tiers, rather than in the Below tier only, and it ties this requirement to rubric item O5.